**secure-api-review: an example policy skill**

`secure-api-review` is Claude Academy's example of a Claude Code skill that applies an API security standard. It is saved at `.claude/skills/secure-api-review/SKILL.md`. The frontmatter between the `---` lines holds `name` and `description`, and the body gives four numbered rules plus a script to run.

```markdown
---
name: secure-api-review
description: Apply the API security standard. Use whenever creating or
  modifying an external-facing endpoint, reviewing API code, or
  generating an OpenAPI spec.
---
# Secure API review
When you create or change an API endpoint:
1. Authentication: every endpoint requires the gateway JWT;
   no anonymous routes outside /health.
2. Input validation: validate request bodies against the OpenAPI
   schema and reject unknown fields.
3. Audit: every state-changing endpoint emits an audit event with
   actor, action, entity and timestamp.
4. Data classification: fields tagged pii in the schema must never
   appear in logs or error messages.
Run scripts/check-endpoints.sh and include its output in your summary.
```